**`node build/index.js`: running the TypeScript MCP client**

`node build/index.js` starts the compiled TypeScript client from the Model Context Protocol (MCP) "Build an MCP client" tutorial. It has to be built first, and it takes as arguments the command that launches the MCP server:

```bash
# Build TypeScript
npm run build

# Run the client
node build/index.js uv --directory /path/to/server run server.py # Python server
node build/index.js node /path/to/build/index.js # Node.js server
```

In the first run line the server is a Python program started through `uv`. In the second it is a Node.js program started with `node`.